**New to this. On Railway, is there a way to try out a pull request before it touches my live app?**

Yes. Railway describes a feature for previewing every change: you spin up isolated environments, and its Claude Marketplace listing names pull requests, staging and experiments as the uses. Each of these environments has its own variables, so a preview for a pull request can carry different configuration values from your staging setup or from an experiment you are running. The isolation is the point here, since the change runs in a separate environment while you look it over.